# Migration brief: moving a JSON output workload to Amazon Bedrock

Our classifier uses JSON outputs, the structured outputs mode in which Claude's response follows a JSON schema. It is moving from the Claude API to Amazon Bedrock, where the feature is also stable. Some rules and limits differ on Claude 5.5 and earlier models.

**What stays the same.** The schema is compiled before Claude runs, and a large one can add latency. A change of any kind, a reworded `description` included, leads to compilation, and an identical schema can be compiled again as well.

**What changes in error handling.**

| Situation | Claude API | Amazon Bedrock |
|---|---|---|
| Organization's share of compile time is used up | 429 `rate_limit_error`, code `schema_compilation_rate_limit_exceeded` | 529 |
| API is busy compiling schemas | 529 `overloaded_error` | 529 `overloaded_error` |

Our alert matches the 429 error code, so it needs a new rule. Claude Models on Google Cloud (Google managed) also returns a 529 for a used-up share. Waiting and retrying suits both rows. For the first row, sending fewer different schemas is the other remedy, and even previously compiled schemas can be refused once the share is spent.

**What changes in request rate.** Bedrock requests are more likely to meet these errors, even though we use one schema, so the sender will go more slowly. The same advice covers Claude Models on Google Cloud (Google managed), organizations with HIPAA readiness enabled, and workspaces with a customer-managed encryption key.

**Retry ownership.** Our code must retry live requests. A request inside a batch that hits either compilation error is retried by the API up to the moment the batch expires.